`taskSessionRetentionDays` is the integer managed-configuration key that Claude Desktop labels "Task retention period". Available since version 1.52386.0, it deletes tasks, with their uploads and outputs, after the set number of days without activity. Its range is 1 to 3,650, and projects and memory stay. It applies only in third-party mode. With the key unset there is no deletion, and an unreadable value deletes nothing. Versions before 19.28495.0 call the key `coworkSessionRetentionDays`.